**Porting a federated Claude API client on Google Cloud from Python to another SDK**

Whatever the language, Workload Identity Federation (WIF) on Google Cloud has three moves. The workload obtains an identity token from the metadata server, trades it at `POST /v1/oauth/token`, and presents the resulting access token to the Claude API. The Python SDK version looks like this:

```python
import os
import anthropic
import google.auth.transport.requests
import google.oauth2.id_token
from anthropic import WorkloadIdentityCredentials


def fetch_google_identity_token() -> str:
    request = google.auth.transport.requests.Request()
    return google.oauth2.id_token.fetch_id_token(request, "https://api.anthropic.com")


client = anthropic.Anthropic(
    credentials=WorkloadIdentityCredentials(
        identity_token_provider=fetch_google_identity_token,
        federation_rule_id=os.environ["ANTHROPIC_FEDERATION_RULE_ID"],
        organization_id=os.environ["ANTHROPIC_ORGANIZATION_ID"],
        service_account_id=os.environ["ANTHROPIC_SERVICE_ACCOUNT_ID"],
        workspace_id=os.environ.get("ANTHROPIC_WORKSPACE_ID"),
    ),
)
```

Only the first move is your code; the SDK performs the exchange and keeps refreshing. When you port the service, look for the option that plays the part of `identity_token_provider`:

| SDK | Option |
|---|---|
| TypeScript | `identityTokenProvider` |
| PHP | `identityProvider` |
| C# | `IdentityTokenProvider` |
| Go | `option.WithFederationTokenProvider()` |
| Java | `IdentityTokenConfig` |
| Rust | `.identity_token()` |

One behavior has to survive the port. Wherever the option accepts a token provider, that provider must return a fresh identity token from the metadata server. Google's identity tokens last roughly 1 hour, and the SDK handles this by calling the provider again and redoing the exchange before expiry.

If part of the service becomes a shell script instead, the automatic loop is gone. A script that outlives the access token's `expires_in` needs its own timer that fetches a new identity token and repeats the exchange.